Camille, an administrator at a consulting firm, fixed a problem on the service Claude calls from Slack. To refresh its recorded status, she types the same address into the setup screen again. The test runs and the screen moves on, but the saved result looks exactly as before.

That is how Claude Tag's Federated agent access treats a gateway address already registered in the same organization. Entering it runs the connection check again, unless she skips it, without changing the stored result. The console then moves to the bundle step, a bundle being what carries the connection to Slack channels.

Re-entering the address therefore won't update the stored result. The run still counts toward the check limit: the console refuses a check that runs many times in quick succession and says how long to wait. When Camille only needs the bundle step, she can skip the check.